# How to find and steer background sessions in Claude Code

A background session is a Claude Code session that works while you are not attached to it. Claude Code 2.1.290, released on October 5, 2026, changed how you address these sessions, how quickly they take new settings, and when they get restarted. Run `claude --version` first to see whether your install includes that release.

**Reach a session by name.** The release added `claude attach <name>` and `claude logs <name>`. Part of the session name works in place of the session id, so for a session named `nightly-migration` you can type:

```bash
claude logs nightly
claude attach nightly
```

**Change settings while the session is busy.** From `claude agents`, you can send `/model`, `/effort` or `/rename` to a background session that is in the middle of a turn. Before 2.1.290 these took effect when the turn ended. The release made them apply right away and without a confirmation, so check the command before you send it.

**Leave `/loop` sessions waiting.** A session can wait on a scheduled wakeup created with `/loop`. Restarting or shutting down such a session could silently lose the wakeup, so 2.1.290 began leaving these sessions running through updates and through low memory.

**Expect cleanup once the schedule is gone.** The same release treated background sessions whose scheduled task no longer exists differently: they began moving to Completed about 20 seconds later, and they can be updated or shut down when idle.